`it cannot reach Claude because ssh's stderr is redirected, for example by a wrapper script` can appear on the `What failed:` line of Claude Desktop's card "Claude's SSH sign-in helper isn't working on this computer", under **View details**. The helper is the program that shows the OpenSSH client's prompts in an SSH remote session. To fix it, change the program that `sshClientPath` names, or the first `ssh` on the user's `PATH`, so that it leaves standard error untouched.